Priya maintains an internal Model Context Protocol (MCP) server and found an accepted proposal describing how to ship agent workflow instructions alongside her tools. She plans to build from it word for word and wonders whether that is safe.

The proposal is SEP-2640, titled "Skills Extension". It belongs to the Extensions Track, has reached Final status, and was created on 2026-04-23 on behalf of the Skills Over MCP Working Group. Because it is Final, the text is kept as a historical record of the design that was accepted, and protocol changes made after finalization do not appear in it. Priya can read SEP-2640 to learn the design and its reasoning, but the authoritative requirements for her implementation are in the current MCP specification and its changelog, so she should check her server against those.